**Q: Are the built-in tools in Claude Managed Agents all or nothing? I want most of them, but not search.**

You can take the whole `agent_toolset_20260401` toolset at once, or switch individual tools with `enabled: true` or `enabled: false`. Per-tool overrides go in the toolset's `configs` array, where `name` identifies the tool. This configuration keeps everything except search:

```json
{
  "type": "agent_toolset_20260401",
  "default_config": { "enabled": true },
  "configs": [
    { "name": "web_search", "enabled": false }
  ]
}
```

The web tools, `web_search` and `web_fetch`, have a finer control as well. When one of them is on, you can restrict the sites it reaches with `allowed_domains` or `blocked_domains`.